**When a header script's relative path resolves under `~/.claude`**

Some MCP header scripts in Claude Code start in `~/.claude`, or in the folder named by `CLAUDE_CONFIG_DIR` if you set that variable, rather than in a project. This happens for four sources: user-scope servers, managed MCP servers, claude.ai connectors, and agent files located outside your project, `--add-dir` directories included. Versions earlier than v2.1.238 behaved differently and launched such scripts from wherever Claude Code had been started. The script is the server's `headersHelper`, the command that supplies dynamic headers when a connection opens.